**The standard Docker Compose change procedure and its gap**

The standard Docker Compose procedure for changing a Claude Enterprise MCP tunnel stops `tunnel-client` and then recreates the `mcp-proxy` and `tunnel-client` containers. It leaves a gap in service: the host takes no new requests until the open calls end and the new tunnel client connects. A separate no-gap procedure avoids this by starting a second Compose project from the same directory before the first is stopped, provided its conditions hold.